**Q: I've run compensation cycles for years. What does the comp command in Anthropic's HR Plugin cover, and what inputs does it take?**

The `/comp-analysis` command in Anthropic's HR Plugin analyzes compensation data in three areas: benchmarking, band placement and equity refresh modeling. For input, you either upload comp data, such as a CSV, or describe your bands. It returns market comparisons, a band placement analysis and recommendations for adjustments.

```
/comp-analysis
```

No integration is required for this. A compensation data MCP connector adds to it, and the plugin's README names Pave and Radford as example Compensation tools that provide market benchmarks and comp band data.